`owner-liveness-sweep` is a CI action in the anthropics/claude-plugins-community GitHub repository. It runs a source-availability and owner-verification sweep across the whole corpus of the plugin marketplace's external github.com entries. The action is report-only. Whatever it finds is written to two places, the step summary and a findings JSON. It never edits the marketplace, and it never removes an entry, whatever the finding.